**First day with Claude Code. It says "Not logged in · Please run /login", though I thought my API key variable would cover that. What am I missing?**

The message means no valid credential is available for this session:

```text
Not logged in · Please run /login
```

Run `/login` to authenticate with your Claude subscription or your Console account.

Since you expected an environment variable to authenticate you, confirm that `ANTHROPIC_API_KEY` is both set and exported in the shell where you launched `claude`. You can also run `/status` to see which credential is currently active.